# How to clear Claude Desktop SSH errors on macOS and Linux devices

These procedures cover four error cards in Claude Desktop SSH remote sessions. Start each one by selecting **View details** on the card.

## The device can't start its own ssh

For "Ask your IT team to fix the configured SSH program", look at two settings. If `sshClientPath` names no program and `sshTransport` is `system-openssh`, the cause is that the device can't start its own `ssh`. The details give the path.

## The operating system blocks the prompt helper

`claude-ssh-askpass` is the helper that shows the OpenSSH client's prompts. For "This computer won't start Claude's SSH sign-in helper":

1. Note the folder named in the details.
2. Allow `claude-ssh-askpass` in that folder.
3. On Linux, if the error is `spawn EACCES`, also confirm that the folder isn't mounted `noexec`.
4. Have the user try again.

## The helper fails its test run

For "Claude's SSH sign-in helper isn't working on this computer", read the `What failed:` line. With `its test run failed`, `its test run timed out`, `its test run sent no answer` or `its test run could not be started`, the user tries again, then quits and reopens Claude Desktop if the card returns. Reinstall only if neither helps. Windows devices, which can also report `it failed while starting up`, get an update instead of a reinstall.

## A domain-style user name is refused

"This computer's ssh refuses a backslash or dollar sign in user names" means that a name such as `DOMAIN\user` couldn't be passed to OpenSSH. Match the last line:

- `needs the Include line in this file to use a full path`: in the named file, write the `Include` path in full, beginning with `/`.
- `couldn't find which system ssh_config this ssh reads` or `couldn't write that file`: have the user try again.